**Q: We rely on schemas to get structured data out of Claude Haiku 4.5. What do I have to touch when we upgrade to Claude Sonnet 5.6?**

You have three items. Two apply to any application that uses structured outputs or strict tools, whatever model it starts from. Add handling for output that fails your schema, and strip nonstandard keywords out of the schemas that you use with those features.

The third depends on where you start. Code coming from Claude Sonnet 4.5 or Claude Haiku 4.5 must replace the `output_format` parameter, so search your Messages API requests for it. That parameter step isn't on the Claude Sonnet 5.6 checklist for Claude Sonnet 5.5, Sonnet 5, Sonnet 4.6, Sonnet 4, or Haiku 5.5.